**How long does a changed domain list last?**

It lasts until the end of the session in which it was changed, and it goes no further. In the Claude Managed Agents beta, a developer can narrow or widen a tool's web access, or revise a permission policy, on a session that is `idle` with no open workflow run. The saved agent never receives these edits. For web access, the values involved are `allowed_domains` and `blocked_domains`, which travel inside the `tools` array of the session update, and that array replaces the previous one in full.